A Claude Platform account is one of the requirements for adding signing in with Claude, a beta option, to an MCP connector. In this context it means a Claude Console organization on the Claude API in which the developer has the Admin role. The OAuth app for the sign-in is created in that organization. Developers who use Claude only through a cloud platform need to create a separate organization.